**What is launch-your-agent, and who is it meant for?**

launch-your-agent is a Claude Code skill published in Anthropic's GitHub repository anthropics/launch-your-agent. Its intended user is a technical founder, and its purpose is to help that founder build whatever they want on Claude Managed Agents, which the repository abbreviates as CMA. The README gives three examples of what that might be: an internal worker, a piece of the founder's own product, or an agent that faces customers. The skill is not tied to one kind of agent. It begins by interviewing the founder about what they want to build and works from the answers.